**Intake review: clearing `@anthropic-ai/sdk` for five teams**

Five teams asked to adopt the Anthropic TypeScript SDK, the library that gives TypeScript and JavaScript code access to the Claude API. Each request was checked against the supported environments.

| Team | Environment | Verdict |
|---|---|---|
| Billing | Node.js 20 LTS, TypeScript 5.0 | Approved. Both versions meet the minimum. |
| Tooling | Deno v1.28.0 and Bun 1.0 scripts | Approved. These are the lowest supported versions of each. |
| Growth | Cloudflare Workers, Vercel Edge Runtime, Nitro v2.5 | Workers and Vercel Edge approved. Nitro must move to v2.6 or greater first. |
| Mobile | React Native | Declined. React Native is not supported at this time. |
| Storefront | Direct calls from a web page | Declined as proposed. See the browser note below. |

**Installation.** Approved teams add the package with one command:

```bash
npm install @anthropic-ai/sdk
```

**Version upkeep.** TypeScript has to stay at 5.0 or above. For Node.js, a release later than 20 LTS counts only while it has not reached end of life (EOL), so Billing should track that status when it upgrades.

**Tests.** Suites that load the SDK need Jest 28 or greater and the `"node"` environment. Storefront's current suite uses `"jsdom"`, which is unsupported at this time.

**Browser note.** Web browsers are disabled by default in the SDK, so that API credentials are not exposed. Storefront's plan assumed the library would run in a page with no further steps, and it does not.

**Unlisted runtimes.** A team that wants another environment can open an issue, or upvote an existing one, at github.com/anthropics/anthropic-sdk-typescript.